**The life of a Zoom ZAK token, in order**

A ZAK token (Zoom Access Key) lets a meeting bot authenticate as a Zoom user. This sequence follows one token from the initial decision to its expiry, based on the bot authentication reference in the Zoom plugin of Anthropic's knowledge-work-plugins repository.

**Stage 1: confirm the need.** An ordinary join works without a ZAK. The reference requires one when "Only Authenticated Users Can Join" is enabled for the meeting, when the bot's profile picture is being changed to match a user, or when a meeting is started as host in the host's absence, in which case the host's ZAK is used.

**Stage 2: obtain an OAuth access token.** The app sends `POST https://zoom.us/oauth/token` with the header `Authorization: Basic {BASE64(client_id:client_secret)}` and the body `grant_type=authorization_code&code={auth_code}&redirect_uri={redirect_uri}`.

**Stage 3: request the ZAK.** With the OAuth scope `user:read:zak` granted, the app calls `GET https://api.zoom.us/v2/users/me/token?type=zak&ttl=7200` and sends the header `Authorization: Bearer {access_token}`.

**Stage 4: read the response.** Zoom returns JSON with the ZAK in the `token` field:

```json
{
  "token": "eyJ0eXAiOiJKV1QiLCJhbGciOiJIUzI1NiJ9..."
}
```

**Stage 5: join the meeting.** This is the only moment at which Zoom checks whether the ZAK has expired.

**Stage 6: the token expires.** If the bot is already in the meeting when the ZAK runs out, it stays connected, since the expiry check took place at join time.